The `/maker-setup` command of the cwc-makers plugin (anthropics/claude-plugins-official) starts by telling Claude to get https://github.com/moremas/build-with-claude into a directory named `build-with-claude/` under the current working directory. When `git` is available on the machine, the instruction is to use `git clone`. If the directory already exists, Claude uses `git pull` instead. This is the first of the command's three steps for onboarding a Code-with-Claude Makers Cardputer.